Vaults, memory stores, webhooks, agents, sessions, environments and self-hosted environment work are the Claude Managed Agents areas on Claude Platform on AWS. One managed IAM policy adds every action in those areas to the `AnthropicInferenceAccess` actions, without granting the whole `aws-external-anthropic:*` namespace. It permits opening the Claude Console through `AssumeConsole` as well, though conditionally rather than outright. That policy is `AnthropicLimitedAccess`.